Response formulation, intent classification and reasoning over a knowledge graph were the jobs for which a financial services support company made Claude its primary model. The choice followed an evaluation of several AI models, and Claude ended up running most of the platform. The reason, in the view of Dimitri Masin, was that its replies were more natural, human-like and authentic than those of other models. Anthropic's case study identifies the company as Gradient Labs.